A vice president of engineering at a telecom company has three possible candidates for advanced AI training. One is an architect who stopped coding years ago, one is a strong programmer who has never built with language models, and one has shipped tools built on them and coached other teams in using AI.

Anthropic's Frontier Deployed Engineer Residency, the first program of Claude Frontier Academy, states who it is for: hands-on software engineers with strong fundamentals, a record of building with LLMs (large language models), and experience helping others adopt AI. Measured against that description, the architect is no longer hands-on and the second candidate lacks the record of building with LLMs. The third matches it, provided her fundamentals are strong. The Academy is nomination only, with a high bar for every program, so the company would be the one to put her forward.